**Troubleshooting Managed Agents sessions in the Go SDK**

These entries cover `client.Beta.Sessions.New`, the beta call that starts a Claude Managed Agents session in the Anthropic Go SDK.

**I don't know which trace URL belongs to my session.** The trace of a session lives at `https://platform.claude.com/workspaces/default/agents/sessions/<session ID>`. The last segment comes from `session.ID` on the object that the call returns. The workspace segment depends on the API key: when the key is outside the Default workspace, `default` has to be swapped for the workspace ID.

```go
fmt.Printf("Trace: https://platform.claude.com/workspaces/%s/agents/sessions/%s\n", workspaceID, session.ID)
```

Here `workspaceID` is a string that your own program supplies. Logging `session.Status` next to the ID records the session's state as returned.

**I have nothing to pass for the agent or environment.** Session creation is the second of two steps. An agent must first be created with `client.Beta.Agents.New`, and an environment must already exist. Check the `err` from agent creation before using `agent.ID`, and check the `err` from session creation before touching `session`.

**`OfBetaManagedAgentsAgent` is not a known field.** This variant starts a session on one specific agent version:

```go
Agent: anthropic.BetaSessionNewParamsAgentUnion{
    OfBetaManagedAgentsAgent: &anthropic.BetaManagedAgentsAgentParams{
        ID:      agent.ID,
        Version: anthropic.Int(agent.Version),
    },
},
```

On Go SDK 2.16.0 or older, the same field is called `OfBetaManagedAgentsAgents`. Use the name that matches the installed release.